**Q: I'm fairly new to git. With the Commit Commands plugin, I assume I still have to stage my files and think up a message before I run the commit command. Is that right?**

No, the command handles both of those steps. In Commit Commands, a git plugin in the Claude marketplace, you type:

```
/commit
```

The plugin then stages your changes automatically, meaning it marks them for inclusion in the commit, and creates the commit with a message generated by AI. If you have edited a few files and want them recorded, typing `/commit` covers the staging, the message and the commit itself. Pushing and opening a pull request belong to a different command in the plugin, `/commit-push-pr`.